The owner of a small travel agency spends her day clicking between client records, quotes and bookings, and she wonders whether she could describe what she needs in a conversation instead. Her agency keeps its work in itinovo.

The itinovo CRM plugin, listed in the Claude marketplace, is made for this. Its listing describes itinovo as "the CRM for travel agencies, tour operators and DMCs", where CRM means a system for managing customer relationships and DMCs are destination management companies. The plugin lets users work on itinovo by talking to Claude, for tasks such as turning a client's request into a draft quote or reviewing the agency's numbers.

To get it, she opens the listing at claude.com/marketplace/plugins/itinovo-crm and uses the "Add to Claude" button.